**Q: I've run sales ops for years and mostly care about stalled deals and win rates. I assume `hubspot-deals-and-forecast` in the HubSpot Skills - Automations.app plugin handles both, and forecast categories too. Is that correct?**

That's correct. In the HubSpot Skills - Automations.app plugin, listed in the Claude marketplace, `hubspot-deals-and-forecast` analyzes HubSpot deal pipelines. Stage aging is the item on its list that matches your concern about stalled deals, and win rates and forecast categories are named directly. One more item completes its scope: amount quality. The full set of things it analyzes is deal pipelines, stage aging, win rates, forecast categories, and amount quality.